**Why list keys might not respond on an older Claude Code**

If Home or End does nothing in a Claude Code list, check the version. Releases earlier than v2.1.280 disregarded those keys in most lists outside panels like `/tasks`, `/skills` and `/mcp`, and they disregarded your `select:first` and `select:last` bindings there too. If a custom paging key fails in the `/mcp` tool list, the relevant version is v2.1.283. Until then, that list used hard-wired PageUp and PageDown keys whatever `keybindings.json` specified.